**I figured that once thinking is off and effort is low, no Claude task could take very long anymore. True?**

False. Thinking off, lower effort and a different model shorten the typical task and its p90, but none of them bounds the slowest tasks, the p99. Bounding those on the Claude API is the job of another group of levers: limits, retries and hedges. Which one fits depends on why the slow tasks are slow, so find that out first by looking at those tasks. If a limit is the right tool, match its unit to the problem: seconds when a user is waiting, calls when loops are the risk, and tokens when replies run long. Any limit you choose still needs a check on your eval.